An in-house lawyer at a software group is reviewing paperwork for an engineer who works at one of its subsidiaries. The engineer wants to contribute to Anthropic's claude-tag-plugins repository, and the lawyer needs to know who the agreement actually treats as the other party: the engineer, the subsidiary, or the whole group.

The answer is in the definitions of the project's Individual Contributor License Agreement (CLA) v2.2. "You" means the copyright owner, or a legal entity authorized by the copyright owner, that is making the agreement with Anthropic.

When the party is a legal entity, the definition widens. The entity making a Contribution, together with all other entities that control it, are controlled by it, or are under common control with it, is considered a single Contributor. If the subsidiary is the contributing entity, a controlling parent and sister companies under common control are counted with it.